**Q: What's the bare minimum my Claude Code `plugin.json` needs? I'd also like users to see a friendlier label than my-plugin-name.**

A Claude Code plugin's manifest is the file `.claude-plugin/plugin.json`, and only one top-level key in it is mandatory: `name`. That value identifies the plugin, should be written in kebab-case, and acts as the namespace for every component the plugin ships. An agent called `reviewer` in a plugin named `deploy-tools` shows up as `deploy-tools:reviewer`.

For the friendlier label, add the optional `displayName` string, which the UI shows instead of `name`. It can contain spaces and any casing, and it plays no part in namespacing or lookup.

```json
{
  "name": "deploy-tools",
  "displayName": "Deploy Tools"
}
```